Whenever a developer messages the help desk asking how close they are to their weekly ceiling, Aiko downloads every row of spend data and searches it in a spreadsheet. The Claude apps gateway can narrow the results for her.

Its `GET /v1/organizations/spend_limits/effective` endpoint takes three filters:

- `user_ids[]`, repeatable, selects principals by OIDC `sub` (the identity provider's stable user ID).
- `period[]`, repeatable, keeps `daily`, `weekly`, or `monthly` rows.
- `q` matches a substring, ignoring case, against the `sub`, the last-seen email, and the last-seen display name.

With only part of a name to go on, she can send:

```
GET /v1/organizations/spend_limits/effective?q=robin&period[]=weekly
```

One caution applies: `q=` and `user_ids[]=` travel in the GET query string, so any proxy or load balancer in front of the gateway captures them in its access logs.